**Why does our consultant's Claude API report give a low-to-high span for "reduce effort / change model" and not one figure? Feels like hedging.**

A span is the right form for that lever. Lowering effort or changing the model trades cost for intelligence, and how much quality you lose on your tasks is unknown until your eval runs. A single number would claim knowledge nobody has yet. The range should come from the published tradeoff curves on Anthropic's Cost Optimization page, applied to the places where your spend is most concentrated. Ask the consultant whether that was the method. Spend is judged per completed task, and a cheaper model that fails still bills its tokens plus the retry, so accept the change only after seeing its measured quality cost.